**Tutorial: what a Python tool function returns, and in what form**

Working with the tool runner (beta) in Anthropic's Python SDK has two stages: describe tools using the SDK's helper, then give them to the runner, which executes them when Claude calls. This tutorial covers the first stage, starting with about the smallest tool possible.

```python
import json
from anthropic import beta_tool


@beta_tool
def calculate_sum(a: int, b: int) -> str:
    """Add two numbers together.

    Args:
        a: First number
        b: Second number
    """
    return str(a + b)
```

No schema is written by hand. `@beta_tool` examines the arguments and the docstring and derives the JSON schema from them. The body calls `str()` because a number counts as structured data, and structured data has to be encoded as a string before it is returned.

Dictionaries follow the same rule, with `json.dumps` doing the encoding:

```python
@beta_tool
def get_weather(location: str) -> str:
    """Get the current weather in a given location.

    Args:
        location: The city and state, e.g. San Francisco, CA
    """
    return json.dumps({"temperature": "20°C", "condition": "Sunny"})
```

TypeScript code would write `JSON.stringify({ temperature: "20°C", condition: "Sunny" })` for the same purpose.

Each string returned above becomes a single text content block. Strings are not the only option across the SDKs: depending on the SDK's tool signature, a tool can return content blocks of type text, image, or document, which makes multimodal results possible.

One adjustment applies if the program uses the async client. Change the decorator to `@beta_async_tool` and declare the function with `async def` instead of `def`.